An hour after Sofia, an IT coordinator at a marketing agency, disabled the option that lets Claude act without step-by-step approval, a copywriter messages that he can still select it. Sofia suspects that her change failed to reach his laptop.

The likelier explanation is that he never closed the app. In Claude Desktop on 3P, the setting is **Allow Auto mode**, with the key `autoModeEnabled`. Auto mode is the mode in which a safety check reviews Claude's actions and blocks the ones it judges risky. Turning the setting off removes Auto mode from both the Claude tab and the Code tab, but the removal takes effect only once each user quits and reopens Claude Desktop. Sofia asks the copywriter to quit the app and open it again, and she sends the same instruction to the rest of the agency, developers included.